**Worked Example: Following a Question Through Enterprise Search**

Suppose that a team has installed Enterprise Search, a plugin from the Claude marketplace, and has connected chat, email and cloud storage. Those are the three tools that the plugin's listing recommends connecting first. A team member wants to know what was decided about a project's schedule.

*Asking.* The team member uses the `/search` command, which queries all sources at once, and phrases the question in natural language. Filters are also available, including `from:`, `in:`, `after:` and `type:`.

*Searching.* According to the listing, Claude decomposes the question into targeted searches across every connected source. For this team, that means three sources: chat, email and cloud storage.

*Answering.* Claude then synthesizes what those searches return into one coherent answer. The answer attributes its information to the sources that supplied it, and it includes confidence scoring based on how fresh and how authoritative the information is.

*Extending coverage.* If the schedule is also recorded in a project tracker that has not been connected, the searches have not covered that tool. The listing states that results grow more complete as more MCP sources, its term for the connected tools, are added. It names the wiki, the project tracker and the CRM as the tools to add as needed, so this team could connect its project tracker next and run `/search` again.